The second step of break-trace, a skill in Anthropic's GL Reconciler plugin (`anthropics/financial-services`), pulls the subledger side of a reconciliation break between the general ledger (GL) and a subledger. The skill directs Claude to the subledger MCP, a Model Context Protocol connector, to fetch the matching transaction. From it Claude gathers the trade id, the trade and settle dates, the counterparty, the source feed and the FX (foreign exchange) rate used.